An auditor reviewing a VPN daemon asks what a review of its setting combinations would miss. She is thinking of build flags and of features that affect each other only through shared data.

The Configuration Interaction Audit, stage 3 of the attack-surface-analysis skill in the Claude Security plugin for Claude Code, states its limits. It covers runtime configuration, meaning the config file and CLI, and not compile-time configuration, so build flags fall outside it. It covers combinations connected in code. Interactions mediated purely through data values and shared state, with no shared predicate, initialization or enforcement point, are caught only when their influence reaches an enforcement point, a location where a security check executes. Claude is told to name that residue in the results rather than paper over it.